**A quick sketch or a tool for the whole crew**

Ramón runs a landscaping company. While chatting with Claude on the web, he got an inline chart that helped him think through mulch quantities. Now he wants a calculator his crew leaders can use all season.

For that he should ask Claude to create an artifact. The inline chart was a custom visual, a beta feature on web and desktop. The main practical difference between the two is persistence. Artifacts are persistent and shareable from the start. Custom visuals help with thinking in the moment and stick around only if the user chooses to keep them.

Something persistent, such as a tool, an app or a document to share, calls for an artifact, so Ramón can write, "Create an artifact that calculates mulch quantities." If he also wants to keep the original chart, Save as artifact converts it into one.